A plugin skill in Claude Cowork, such as `/variance-analysis` from the Finance plugin, is a starting point. Users can customize it with their own practices, or save a finished task as a skill of their own, with a prompt like this:

```
Make what we've done in this task so far into a skill, or edit the /variance-analysis skill with my feedback.
```

Once the customized skill is shared with teammates, everyone on the close runs the same version, threshold, format and voice.